To reveal precisely where a supplier's response departs from what was requested, the claude-for-manufacturing plugin shapes its bid record after the response format the package mandated. That format is set out in the `supplier-quote-request` skill's `reference/bid-comparability.md`. A response that follows it leaves no field unfilled, and one that ignores it exposes its gaps. Every supplier response gets one such record at ingest, and the supplier-bid contract calls it the supplier bid.